Running setup and connecting a tunnel client are the two events at which Anthropic checks the address of a Claude Enterprise MCP tunnel deployment. The list behind that check is the Claude IP allowlist, which matters only for organizations that have one. Its scope is not limited to a single credential: it applies to setup tokens and to connect tokens alike. Plan for both events when collecting the egress addresses that an Owner or Primary Owner will add.